**What's an AI "center of excellence," and what does one do day to day?**

In Anthropic's Enterprise AI Transformation Guide for Retail, centers of excellence are specialized teams dedicated to sustaining and expanding a retailer's AI capabilities. The guide assigns them three kinds of work. They develop best practices for implementation across functions, which keeps approaches consistent and knowledge shared. They provide technical support and troubleshooting when users run into challenges. They also experiment systematically with new use cases.